To find out whether a Claude Enterprise member's limit was set by an automatically approved increase request, call the Claude API's List Effective Spend Limits (not available to Claude Console organizations). When the row's `source` has type `user`, the member's own per-user limit, and that limit was raised automatically, the row gives the request's `slir_...` ID in `spend_limit_increase_request_id`, together with `expires_at` and `reverts_to`. The object holding those three fields is `auto_raise`, which is `null` in every other case.